Two questions follow a failed Claude API request: whether to try again and how long to pause first. For the pause, the beta Anthropic Rust SDK uses the duration in the `retry-after` header, or else a short exponential backoff. For the decision itself, a `true` or `false` value on the response takes precedence over the HTTP status when present, and the header carrying it is `x-should-retry`.